**Q: I added `io.modelcontextprotocol/tasks` to my client's capabilities, but we negotiated MCP version `2025-11-25` and the server never gives me a task. Is the server broken?**

The server is behaving correctly. SEP-2663 (created 2026-04-27) states that the Model Context Protocol Tasks extension is not defined under protocol version `2025-11-25`. Servers MUST NOT treat the `io.modelcontextprotocol/tasks` capability as enabling tasks under that version, and your requests proceed as if the client had declared no task capability at all.

The extension's full lifecycle applies under `2026-06-30`. On `2025-11-25`, tasks exist only as the legacy experimental feature, which uses the `tasks.*` capability and a per-request `task` parameter on `CallToolRequest`.